**Recording what a Claude Tag Bundle is for**

The purpose of a Claude Tag Bundle (a named set of access for Claude in Slack) can be written in a text field limited to 2,000 bytes of UTF-8, a limit measured in bytes and not in characters. White space at the start and end is stripped, and a blank value or null erases the text. In the beta Update Bundle endpoint of the Claude API, this optional field is `description`:

```json
{ "description": null }
```